**Q: I'm reading old code and trying to date it by model names. When did the Anthropic TypeScript SDK add `claude-3-5-sonnet-20240620`, and wasn't haiku added just once?**

The Anthropic TypeScript SDK (`anthropic-sdk-typescript`) added the `claude-3-5-sonnet-20240620` model in version 0.24.0, released on 2024-06-20, the same date that appears in the model ID.

Haiku showed up twice in 2024. Version 0.18.0 (2024-03-13) added a haiku model, and version 0.32.0 (2024-11-04) added a new haiku model. In chronological order, the three additions were a haiku model in March, `claude-3-5-sonnet-20240620` in June and the new haiku model in November. A mention of "haiku" alone therefore won't tell you which of the two releases the code followed.